**Q: With Claude Code running on `--plugin-dir ./plugins`, what happens if I drop a new plugin into that folder or delete one mid-chat?**

In an interactive session, Claude Code follows those changes. A subfolder you add loads as a new plugin once its `.claude-plugin/plugin.json` manifest exists, unless the subfolder's name starts with `.`. When you remove a subfolder, its plugin unloads. A message appears in the session for each change.

One exception applies. If loading or unloading the plugin mid-conversation would invalidate the prompt cache, Claude Code holds the change, and the message tells you to run `/reload-plugins` to apply it. All of this depends on passing a folder of plugins to `--plugin-dir`, which requires Claude Code v2.1.265 or later.